# Design note: scoping SCIM across several Claude and Console organizations

**Context.** A company has a Claude Enterprise organization and a Claude Console organization, both joined to the same Enterprise parent organization. SCIM directory sync, which provisions and deprovisions users from Identity Provider (IdP) assignments with no login needed, is available to both. The open question is whether to add group mappings.

**Option A: SCIM alone.** Every user assigned to the Anthropic app in the IdP is provisioned to all organizations joined to the parent, so each person would appear in both Claude and Console. Removing someone from the IdP app removes them automatically. Roles and seat types, however, would be maintained by hand.

**Option B: SCIM with group mappings.** A user in at least one mapped group is provisioned, with the appropriate role, only to the organizations where that group has been added. A group added only in Console places its members in Console and not in Claude. Changes of role or seat type propagate from group membership on their own, and revoking group access removes the user.

**Decision.** Option B, because not everyone needs both products.

**Role design.** The two organizations draw on different role lists. Claude Enterprise, whether seat-based or usage-based, offers Owner, Admin, User and Custom, whereas a Team plan has only the first three. Console offers Admin, Developer, Limited Developer, Billing, Claude Code User and User. Engineering groups map to Developer in Console, and finance maps to Billing.

**Custom role.** One IdP group maps to Custom in Claude Enterprise. Its members carry no default permissions, and their access is defined wholly by the custom roles assigned to their groups in Claude, so those custom roles have to be assigned for these members to have any access.